Archiving or deleting an agent in Claude Managed Agents can archive a scheduled deployment as a consequence, and the webhook for that is `deployment.archived`, which direct archival also fires. Other changes to a scheduled deployment have their own `data.type` values. Editing the schedule or another property sends `deployment.updated`. Resuming the schedule after a `deployment.paused` sends `deployment.unpaused`. The start and the permanent end of the resource are marked by `deployment.created` and `deployment.deleted`.